**Claude Opus 4.6 through Opus 5: IDs and prefixes on Bedrock**

Claude Opus 4.8 (`anthropic.claude-opus-4-8`) and Claude Opus 4.7 (`anthropic.claude-opus-4-7`) each take all five inference profile prefixes on Amazon Bedrock: `global`, `us`, `eu`, `jp` and `au`. Claude Opus 5 (`anthropic.claude-opus-5`) takes four of them and lacks `jp`. Claude Opus 4.6 has the same four, and its base ID carries a `-v1` suffix: `anthropic.claude-opus-4-6-v1`. A prefix sets request routing, and AWS can add prefixes during a model's life.